**Our federation rule already has `workspace:manage_tunnels`. Can that same token call our tunneled MCP server through the Messages API?**

That scope alone is not enough, because `workspace:manage_tunnels` grants no access to the Messages API. For MCP tunnels on Claude Platform (research preview), it is the scope your tunnel stack's federation rule needs for programmatic access to the Tunnels API. Calling a private Model Context Protocol (MCP) server through the Messages API with a Workload Identity Federation token requires the `workspace:inference` or `workspace:developer` scope instead. The token must also be for the workspace in which the tunnel was created.